**Q: I'm new to Zoom Contact Center on Android. Which channels does the SDK offer, and how do I get hold of each one?**

The Zoom Contact Center SDK for Android exposes four channel services, each with its own getter method. As listed by the `contact-center/android` skill of the partner-built Zoom plugin in anthropics/knowledge-work-plugins, they are:

- `getZoomCCChatService()` for chat
- `getZoomCCVideoService()` for video
- `getZoomCCZVAService()` for ZVA
- `getZoomCCScheduledCallbackService()` for scheduled callback

The four names share one pattern: each starts with `getZoomCC`, continues with the channel name, and ends in `Service()`. An app adding chat uses the first, and an app offering scheduled callbacks uses the last. The skill also requires that services be released on teardown.